`json.loads` throws an error on the very first spreadsheet in a Python tool that copies glaze recipes from a pottery supplier's claude.ai chats. Its author tested only with Markdown drafts and assumed every download would parse the same way.

The Claude Compliance API, available to Claude Enterprise organizations, answers the two kinds of download differently. The file content endpoint streams a chunked binary response, so its bytes go straight to disk. The artifact content endpoint returns a JSON object. Artifacts are versioned documents, such as code or Markdown, that the assistant generated or updated. In that object, `content` holds exactly one version's text, while `title` and `artifact_type` describe the artifact.

The tool needs two branches: write raw bytes for files, and parse JSON for artifacts. Both calls use a Compliance Access Key with the `read:compliance_user_data` scope.